While reviewing a pull request for a Zoom staffing integration, a senior engineer sees that a colleague copied a request path out of a sample workflow. She wonders whether a sample is the right place to take path names from.

The Zoom plugin in Anthropic's knowledge-work-plugins repository separates the two jobs. Its Workforce Management reference file, `workforce-management.md` in the rest-api skill, says it is meant for endpoint discovery and inventory. The skill's `examples/` folder is for orchestration patterns, meaning ways of arranging calls into a workflow. The file's own wording is: "Use `../examples/` for orchestration patterns, not as the canonical source of path names."

She asks the colleague to keep the workflow pattern but confirm each path against the reference file, whose methods and paths are generated from the official Zoom API Hub OpenAPI document.